Keycloak is an open-source server that can serve as the authorization server for workload authorization grants, the beta feature through which self-hosted Claude Managed Agents gets an OAuth access token for each agent. It needs extra setup for this role. One rule also applies in the Managed Agents settings file: the Keycloak entry under `agent_identity.wag.authorization_servers` must list only one MCP server's full URL in `urls`.

```yaml
agent_identity:
  wag:
    authorization_servers:
      - issuer: https://login.example.com
        urls:
          - https://mcp.example.com/tickets
```